**I assumed `claude_project_tag_key_updated` fires when someone changes a tag on a project, but I'm not seeing those edits. What should I watch?**

Watch `claude_project_tags_updated`. In the Compliance API feed (`GET /v1/compliance/activities`), `claude_project_tag_key_updated` covers changes to the tag key itself, meaning the label definition such as a cost code. Changes to the tags on one Claude project have their own type.

A `claude_project_tags_updated` activity identifies the project in `claude_project_id` and can carry two arrays of tagged IDs. `set_claude_project_tag_key_ids` lists the tag keys whose value on the project was set or changed. `removed_claude_project_tag_key_ids` lists the tag keys whose value was removed from the project. Both arrays are optional, so your parser should cope with either one being missing.